**Is there a separate setting I need to find to get Claude to show pictures from the internet?**

No separate setting is needed. Image results are part of Claude's web search feature, so once web search is enabled, Claude can search for images and display them directly in your conversation, alongside its text response.

To enable web search, click the "+" button in the lower left corner of the chat window and select "Web search" in the dropdown. On a Team or Enterprise plan account, an Owner or Primary Owner must first enable web search for the workspace in Organization settings > Capabilities. The new Claude experience has no toggle, and Claude searches the web when it helps.